### "I set 120 seconds, so why is my request still open?"

A slow drip of bytes can keep a raw HTTP call to Claude Managed Agents open without end, even when a timeout has been set. Every byte received resets the read timer, so the limit covers only the gap between chunks and never the total duration. This holds for `httpx.Timeout(120)` and equally for `timeout=(5, 60)` in `requests`. For that reason, Python code that polls session events should prefer the Anthropic SDK, whose method is `client.beta.sessions.events.list(session_id=session.id)`, over a hand-rolled HTTP loop.